**Q: Two households with the same surname. Who decides which one the alts brief is about?**

The advisor does, with the main Claude session handling the question. In the alts-brief skill of Anthropic's Claude for Financial Advisors plugin, each platform is read by a subagent called `claude-for-financial-advisors:source-extract`, and that subagent never resolves a household's identity. A read that finds several candidates or a different household returns `IDENTITY MISMATCH` along with what it saw. The skill then tells Claude, in the main conversation, to show the advisor the candidates, confirm which one is meant, and re-dispatch the read.